A conversation can keep moving while the Claude API writes its summary. Say the summarized history ended with a user asking for field names, and the answer came in before the summary did. The summary says nothing about that answer, so the application keeps it verbatim, directly behind the summary block. The result opens with back-to-back `assistant` messages, which is fine as long as the block leads. This is the behavior of on-demand compaction (beta header `compact-2026-09-04`), and it is the foundation for the pattern called compaction in the background.